**Fixing a typo in an old message can break the next call**

An application corrects a misspelled word in the first user message of a long Claude API conversation, then resends the history along with Claude's earlier thinking blocks. The developer expects, at most, a prompt cache miss. If the model has preserved thinking, the request can instead be rejected. The same holds for revising the system prompt or the tools. In each case, the outcome to watch for on a request that passes thinking blocks back is a 400 error.